Spotting churn risk, meaning the chance that a customer leaves, or an expansion opportunity before either side has asked was the goal of one agent planned at OpusClip. The agent would get there by monitoring usage, support, and CRM data continuously. OpusClip, whose B2B revenue team builds its workflows with Claude Code, described it as a CSM (customer success manager) account-health watcher and counted it among three proactive use cases the team was building toward.